"Internal use only — not for prospect distribution" is the marking that keeps one document in Claude for Financial Advisors, an Anthropic plugin, away from the prospect it describes. Its footer adds, "Does not route through /compliance." The marking shares a header line with the date of preparation and the name of the advisor. The document is the prospect-intake skill's analyst handoff, whose template is titled "[Prospect Name] — Analyst Handoff".